# How to page backward through models on Claude Platform on AWS

This walkthrough uses curl and the beta List Models method (`GET /v1/models`) on Claude Platform on AWS to move from one page of models to the page before it.

**1. Set the environment.** You need `AWS_REGION`, `AWS_ACCESS_KEY_ID`, `AWS_SECRET_ACCESS_KEY`, `AWS_SESSION_TOKEN` and `ANTHROPIC_AWS_WORKSPACE_ID`.

**2. Request a page.** On this platform the call is signed with AWS SigV4, and a header identifies the workspace:

```bash
curl https://aws-external-anthropic.$AWS_REGION.api.aws/v1/models \
    -H 'anthropic-version: 2026-10-21' \
    --aws-sigv4 "aws:amz:$AWS_REGION:aws-external-anthropic" \
    --user "$AWS_ACCESS_KEY_ID:$AWS_SECRET_ACCESS_KEY" \
    -H "x-amz-security-token: $AWS_SESSION_TOKEN" \
    -H "anthropic-workspace-id: $ANTHROPIC_AWS_WORKSPACE_ID"
```

**3. Read the top level of the reply.** It has four fields: the model array `data`, the cursors `first_id` and `last_id`, and the flag `has_more`. A cursor is a model ID that marks where a neighboring page begins or ends.

**4. Move forward once.** Repeat the command with `?after_id=` and the value of `last_id` appended to the URL. The reply is the next page.

**5. Step back.** From that second reply, store `first_id`, the ID at the head of its `data` list, in `FIRST_ID`. It can be null, so check it. Then pass it as `before_id`:

```bash
curl "https://aws-external-anthropic.$AWS_REGION.api.aws/v1/models?before_id=$FIRST_ID" \
    -H 'anthropic-version: 2026-10-21' \
    --aws-sigv4 "aws:amz:$AWS_REGION:aws-external-anthropic" \
    --user "$AWS_ACCESS_KEY_ID:$AWS_SECRET_ACCESS_KEY" \
    -H "x-amz-security-token: $AWS_SESSION_TOKEN" \
    -H "anthropic-workspace-id: $ANTHROPIC_AWS_WORKSPACE_ID"
```

This returns the page immediately before that model. In this reply, `has_more` describes the backward direction, because that is the direction the request asked for.